Three teams at a furniture retailer each built their own small app on top of the same MCP (Model Context Protocol) server. Olga, who administers that server, notices that each team has pasted its own slightly different opening exchange for summarizing product sheets.

MCP prompts let her define that exchange once. A prompt is a reusable set of user and assistant messages, defined on the MCP server, that MCP clients can invoke. Because it can include both kinds of message, it can hold an exchange as well as a lone instruction. A Python client finds what is on offer by calling the session's `list_prompts()` and fetches one with `get_prompt(prompt_name, args)`. The `messages` in the result form a conversation ready to be fed directly into Claude, so each team's app can invoke Olga's version.